A declined request can come back with no answer, or only part of one, from a Messages API call or during a Managed Agents session. Both APIs keep this behavior always on, although each applies it only to select models. The behavior is called a classifier refusal, after the safety classifiers that check requests and responses. Developers on the Claude API get it as Beta in Managed Agents and as Available in the Messages API.